Human confirmation before state changes is one reason to keep certain Model Context Protocol (MCP) tools away from Claude, and building an assistant that only reads is the other. For both, the recommended step in the Claude Messages API's beta MCP connector is to disable the write or destructive tools by name:

```json
{"type": "mcp_toolset", "mcp_server_name": "google-calendar-mcp", "configs": {"delete_all_events": {"enabled": false}, "share_calendar_publicly": {"enabled": false}}}
```

Tools absent from `configs`, the per-tool override object, remain enabled. The technique is known as denylisting.